**Why two conditions in this bash `if`?**

*Inherited a script that calls `claude-fable-5-2` with the beta `fallbacks` parameter. Could I drop one half of this test?*

```bash
if [ "$(echo "$response" | jq -r '.stop_reason')" != "refusal" ] && \
   echo "$response" | jq -e '[.usage.iterations[]? | select(.type == "fallback_message")] | length > 0' > /dev/null; then
  echo "fallback model served this turn"
fi
```

Each half does a separate job. The second looks for `fallback_message` entries in `usage.iterations`, the Claude API's served-by signal, which also covers sticky turns (those with no `fallback` content block). The first is there because the fallback model may have refused too, leaving a final `stop_reason` of `"refusal"`. Without it, the script would report a served turn when the whole chain declined.